A graduate student in materials science keeps hearing about AI models that are said to do more than predict text, and he wants to know what one such kind of model is actually built from and what it is meant for before mentioning it in a lab meeting.

SandboxAQ's listing in the Claude marketplace answers both points for its Large Quantitative Models, abbreviated LQMs. According to the listing, LQMs "combine physics-based simulation with machine learning." Two ingredients are named: simulation grounded in physics, and machine learning. The listing also states the purpose, which is to accelerate drug discovery and materials innovation. For his meeting, the student can report that this is SandboxAQ's own description of its LQMs, and that materials innovation, his field, is one of the two areas SandboxAQ names.